**I assumed that contributing to MCP means signing my copyright over, and that everything sits under one license. True?**

Neither part is right. The Model Context Protocol (MCP) project takes contributions with no copyright assignment. It also uses two licenses, depending on what you contribute. Code and specification contributions are made under the Apache License 2.0. Other documentation is contributed under CC-BY-4.0. A patch to code or a change to the specification therefore falls under Apache 2.0, while documentation outside the specification falls under CC-BY-4.0. The governing text for licensing and intellectual property is the project's General Project Policies.